`thinking_mismatch_allowed` can show up when a Claude request leaves `prefix_mismatch_behavior` unset. It indicates that the prefix check of preserved thinking, which tests whether the conversation ahead of a replayed `thinking` block is unchanged, was merely recorded for that request. The result describes one request only. With the field still unset, a subsequent request can receive the 400 in its place.